The SDK's limit on resuming requests is the spending control for Resumable Messages when the SDK resumes automatically. Resumable Messages, in beta, continues a paused Claude turn with additional requests, and the API bills every request of the turn that it serves. A resuming request is one of those continuations. With automatic resumption turned over to the SDK, set this limit, because `max_tokens`, `server_timeout_minutes` and a server tool's `max_uses` restrict only one request apiece.